**Q: I assumed any RAG lesson in a vendor course would stop at embeddings. Is that the case for Claude Academy's Vertex AI course?**

No, embeddings are only one early lesson. The "Retrieval Augmented Generation" (RAG) module of the Claude Academy course "Claude with Google Cloud's Vertex AI" starts with text chunking strategies and text embeddings, then presents the full RAG flow and a lesson on implementing it. Four more lessons follow: BM25 lexical search, a multi-index RAG pipeline, reranking results and contextual retrieval. The module ends with a quiz on Retrieval Augmented Generation, and the "Features of Claude" module comes next.